**Keeping Zoom from retrying an RTMS webhook**

Zoom may resend an RTMS webhook while it is still waiting for a reply, so a handler that finishes its heavy work before answering invites a retry. The pattern below is the one marked as wrong:

```javascript
// WRONG: Processing before responding
app.post('/webhook', async (req, res) => {
  await heavyProcessing(req.body);  // Zoom may retry while waiting!
  res.status(200).send();
});
```

The fix is to swap the order: send the HTTP 200 at once with `res.status(200).send()`, then hand the body to asynchronous processing such as `handleRTMSEvent(req.body)`. This respond-first rule comes from the RTMS webhooks reference in the Zoom plugin for Claude.